An engineering manager has a team of mixed experience. One engineer opened Claude for the first time recently, and another has been building AI features for a long while. She wonders whether Anthropic's developer event suits both of them, and whether it suits her.

Anthropic describes Code with Claude as designed for software developers, engineers and technical leaders who are building with AI, which covers all three people. On experience, Anthropic says attendees will find sessions tailored to their level, whether they are just getting started with Claude or are experienced builders. The newcomer and the veteran each fall within the intended audience, and the manager herself fits as a technical leader.